Several subagents in a travel-planning app look up flights, hotels and rail fares, yet the logs show each lookup starting only after the previous one ends. The lookups are independent and could happily overlap. The app uses Claude Managed Agents, the lookups are custom tools (tools that the application executes), and the SDK's session tool runner for Python, TypeScript and Go is what executes them.

The queueing is the runner's normal behavior: it runs custom tool calls one at a time. When a session uses async tools or subagents, raise the runner's `max_concurrent_calls` setting so that calls can run side by side. The condition is that your tools can overlap. Read-only fare lookups qualify, so this developer raises the setting. Tools that would interfere with each other are a reason to leave it alone.